An airline baggage app needs flight numbers like `BA283` pulled from passengers' messages, with an optional leg suffix such as `-2`. The current code trims spaces and uppercases whatever Claude returns.

Structured outputs on the Claude API make Claude follow a JSON Schema, and the `pattern` keyword describes a string with a regular expression:

```json
"flight": {
  "type": "string",
  "pattern": "^[A-Z]{2}\\d{1,4}(-\\d)?$"
}
```

Every piece of that expression is supported. The `^...$` anchors give full matching, and partial matching is available too. Supported quantifiers are `*`, `+`, `?`, and simple `{n,m}` cases. Supported character classes are `[]`, `.`, `\d`, `\w`, and `\s`, and groups are written `(...)`. Inside JSON, each backslash is doubled.

Simple patterns like this one work well, while complex patterns might result in 400 errors. Some rules and limits differ on Claude 5.5 and earlier models.